**The `run` command and the Agent Proxy image**

The `run` command of Claude Code's self-hosted Agent Proxy (`claude self-hosted-agent-proxy run`, public beta) downloads the proxy's binary when it starts and places it in `$XDG_DATA_HOME`. For that reason, a container image for a Kubernetes pod holds Claude Code v2.1.352 or later, not the proxy binary itself. The command also checks the download location: it refuses a folder on that path that another user can write. The top folder of a Kubernetes `emptyDir` volume is one such folder, so it can't serve there.